**Grounding endpoint policy in test results**

Decisions about endpoint policy and rollout can rest on stored test results. An organization runs automated Zoom Probe SDK diagnostics over its approved browser/device matrix, saves the pass/fail score along with the feature support profile, and lets that certification output steer policy and rollout. In the `probe-sdk` skill of the partner-built Zoom plugin, published in the `anthropics/knowledge-work-plugins` GitHub repository, this use is called "Managed Device Certification."